**Can Claude look things up on the web from inside PowerPoint or Excel if we don't use Claude accounts?**

That depends on the connection path. Web search in the Claude Office add-ins works with a Claude account. On third-party platforms it is available on Vertex AI direct, on Foundry direct, and on LLM gateways that the add-in detects as routing to Google Cloud Vertex AI, Microsoft Foundry, or the Anthropic API, in each case only where the provider allows it. Amazon Bedrock doesn't support it.

The add-in checks availability when it connects and again whenever you change models. These third-party conditions also apply to members of an organization that manages the add-in from the Enterprise Admin Console.